Precedence in an `mcp_toolset` settles which value applies when a tool setting could come from more than one place. The toolset configures a remote Model Context Protocol (MCP) server's tools for the beta MCP connector in the Claude Messages API, and the order runs from highest to lowest:

1. The tool's own entry in `configs`
2. The set-level `default_config`
3. System defaults, which are `enabled: true` and `defer_loading: false`

If `default_config` says `"enabled": false` and a tool's `configs` entry says `"enabled": true`, that tool is enabled.